Claude Opus delivers the highest level of intelligence among Claude's three model families (Opus, Sonnet and Haiku). It is designed for complex scenarios that require sophisticated reasoning and planning. The extra intelligence comes with a trade-off: Opus has moderate latency and a higher cost, so teams that use it pay more and wait longer for responses.